**The MCP community SECURITY.md**

The MCP community SECURITY.md is what to follow when reporting a security vulnerability in the Model Context Protocol (MCP) Registry itself, which is currently in preview. It is located at `https://github.com/modelcontextprotocol/.github/blob/main/SECURITY.md`. A spam or malicious server listed in the registry is a separate case, reported to the underlying package registry and through a GitHub issue with a title beginning `Abuse report: `.